**What does Enterprise Frontier Safeguards cost?**

*My finance lead wants a line item before we roll out Enterprise Frontier Safeguards on Claude Models on Google Cloud (Anthropic managed). Is it an add-on fee from Anthropic, or is it really free? I'd rather not be surprised later.*

Anthropic bills nothing for Enterprise Frontier Safeguards (EFS) itself, which is in beta. The costs show up on your cloud provider's invoice, because EFS needs a storage bucket of your own. Expect charges for storage, for reads and writes, for key operations, and for whatever network transfer applies.

Network transfer deserves a closer look. Anthropic accesses your bucket, both reading and writing, from Anthropic's own regions, and that can influence what you pay for transfer. Choose the bucket's cloud account and region before you begin setup.